**After an internal server error: what Anthropic needs to trace it**

A call to the beta Claude Managed Agents API fails with status 500, an internal server error whose type is `api_error`, and the developer decides to tell Anthropic. The report should carry the identifier from the error body, a string such as `req_011CRv1W3XQ8XpFikNYG7RnE`, because Anthropic uses it to trace the request from end to end. That string is the value of the `request_id` field, and the same advice holds for other reported issues.